**Comparing the description and the tool list of the Crypto.com plugin**

The Claude marketplace page for the Crypto.com plugin (claude.com/marketplace/plugins/crypto-com) presents the plugin in two ways. One is a sentence of description: "Real time price quotes, order books, conversions, candlestick charts and more for cryptocurrency tokens from Crypto.com". The other is a list of nine tool names, a tool being one named function of the plugin. Anyone deciding whether to use the page's "Add to Claude" link can read the two side by side.

The listing does not assign tools to features, so the table below pairs them only where the wording overlaps.

| Feature in the description | Tool names that share a word with it |
|---|---|
| Real-time price quotes | `get_mark_price`, `get_index_price` |
| Order books | `Get_book` |
| Candlestick charts | `Get_candlestick` |
| Conversions | none of the nine names mentions conversion |

Those rows account for four of the nine tools. The remaining five use words that the descriptive sentence does not contain. Four of them form two pairs, each with a plural and a singular version: `get_instruments` goes with `get_instrument`, and `Get_tickers` goes with `Get_ticker`. The fifth, `get_trades`, is listed only in the plural and comes first in the listing's order.

Capitalization differs across the set. `Get_candlestick`, `Get_tickers`, `Get_ticker` and `Get_book` start with an uppercase letter on the page, while `get_trades`, `get_mark_price`, `get_instruments`, `get_instrument` and `get_index_price` are written entirely in lowercase.